# On-call runbook: thread errors in the agent service

Applies to: our agent's use of message threads on the Claude API's Messages endpoint (beta header `message-threads-2026-08-12`). A *continue* request sends new messages after a `previous_message_id`. A *replay* is a new create request carrying the full conversation from our stored copy.

## Alert: 404 right after a streamed response begins
Check when the continue request was sent. The response `id` arrives in `message_start`, but it is safe to continue from only after `message_stop`. A request sent sooner can return a 404.

## Alert: continue stream cut off
If the stream ended before `message_stop`, send exactly the same continue request again. If that attempt returns `thread_already_continued` or `thread_continue_in_flight`, replay.

## Alert: agent stuck after `pause_turn`
Resume with a continue request that points at the paused response's `id` and sets `"messages": []`. Hold back any new `user` message while the turn is paused. On a 404, replay, and confirm that the replay includes the paused response.

## Alert: 400 `thread_fingerprint_mismatch` after a deploy
Look for a config change that turned server-side `fallbacks` on or off. On the Claude API, a thread must send that field on all its requests or on none. A new value is accepted; adding or removing the field is not. Restore the earlier setting for live threads, or start new threads.

## Alert: 400 `thread_unsupported_request` after a caching change
Count the `cache_control` breakpoints. The limit with `thread` is 4. Include the top-level one, plus those the create request set on `system` and `tools`, which count again on each continue request. A fifth triggers this error. Breakpoints already sent on the thread cannot be moved or removed.